**Q: New to this. Is the MCP Inspector's terminal mode only for looking at lists, or can I actually do things with a server?**

You can act on the server as well as view it. In the MCP Inspector TUI:

- **Resources** (`r`) lets you browse resources and read them.
- **Prompts** (`m`) lists prompts and renders them with arguments.
- **Tools** (`t`) shows tools and executes them through form-like inputs.
- **Subscriptions** (`u`) subscribes to resources and unsubscribes from them.
- **Skills** (`k`) lists a server's skills and verifies their digests and frontmatter.
- **Tasks** (`s`) lists tasks, fetches their results, cancels them, and clears finished ones.

The last three depend on the server: they appear only once a connected server supports resource subscriptions, the skills extension, or Tasks, respectively.